**How to connect Claude to a Statsig project**

The Statsig plugin on the Claude marketplace is a connector that lets you explore experiments, inspect feature flags, and manage your Statsig project's configuration from Claude. Setting it up involves a choice about access, and that choice shapes what Claude can do afterwards.

1. Open the Statsig listing on the Claude marketplace and choose **Add to Claude**.
2. Sign in to Statsig when the connection asks you to.
3. Select the Statsig project that you want to authorize.
4. Select the access level that you want to grant.

Once connected, the connector works through the Statsig project access that you authorized. The set of tools you end up with depends on two things: your access and the way your project is configured. Two people who add the same plugin can therefore find different tools available to them.

Consider the access level before you confirm it. Creating resources and making authorized configuration changes through the connector both require write access. If you want Claude to create or change things in the project, write access is the condition for that.

Granting write access does not remove Statsig's own controls. Your project's permissions continue to apply, and so do its review requirements. In addition, updates and sensitive operations require confirmation, so expect to confirm those actions when you ask Claude to carry them out.